**iManage and Microsoft 365 connectors for diligence outputs**

The iManage and Microsoft 365 connectors handle the outputs of data room diligence in Claude Cowork. iManage writes three items back to the matter workspace: the document index, the issues list, and the diligence summary. Microsoft 365 determines the file formats the deal team receives, with the document index landing as Excel and the diligence summary as Word.